**Q: Do I have to add Salesforce and Slack to Claude one by one for the Salesforce in Claude plugin to work?**

No. The Salesforce in Claude plugin includes both the Salesforce connector and the Slack connector, the links between Claude and those two services. Because they're bundled, the plugin works without connecting each service separately.

Some setup remains on the Salesforce side. A Primary Owner or Owner of the Claude organization configures the Salesforce MCP connector under Organization settings > Connectors, and each member signs in to Salesforce with their own account on first use. The plugin is a beta for paid Claude plans, limited to organizations Salesforce approves through its beta sign-up.